**Design note: putting checkable lines in an Outcomes rubric**

*Context.* With Outcomes in Claude Managed Agents (beta), the task description tells a writer agent what to make, and the rubric tells a separate grader agent how to check it. This note covers how specific a rubric criterion should be.

*Decision.* Write each criterion as a line that the grader can test against the artifact. Repeating the task's topic names is too loose.

| Task wording | Rubric wording |
|---|---|
| "cover demand charges" | "a $/kW figure or a % of operating cost" |
| "named-operator economics" | "the SEC filing itself, not a press release" |

*Evidence.* These pairs come from the Claude Cookbook's Outcomes example, published May 3, 2026, in which the writer drafted a cited brief on EV fast-charging economics. The notebook's model setting defaults to `claude-sonnet-5-5`. In the original run, the grader sent back two drafts that the left-hand wording would have accepted. Coverage rose from 5 of 7 items to 6 of 7 and then to 7 of 7. The third grading pass returned `satisfied` with 6 of 6 citations verified, after 12m 56s. Those figures describe one run, and a repeat will likely produce different results.

*The close case.* The second draft cited a sec.gov URL, which on its face met the task. The rubric, however, asked for GAAP net income or net loss from the operator's most recent 10-K or 10-Q. The cited document was an 8-K Exhibit 99.1, an earnings press release filed with the SEC, and the grader refused it on that ground. The writer then found EVgo's 10-K on EDGAR. A rubric lacking this distinction would have ended the loop a pass sooner and delivered the weaker brief.